**A teammate calls the credential that edits our Claude IP allowlist low risk, since it only touches network ranges. Agree?**

No. Whoever can replace the list through the Admin API's IP allowlist endpoints (beta, `admin-ip-allowlist-2026-10-22`) can do damage in two opposite directions. They can broaden the list until every IPv4 address is admitted. They can also shrink it so that every system the allowlist covers is blocked apart from their own, and in a Claude Console organization that includes your production API traffic.

Claude Enterprise has a further catch. An Enterprise Admin API key holding the `write:ip_allowlist` scope stays usable when the person who created it moves to another role or leaves the organization, so offboarding that person doesn't stop the key.